`anthropic.ModelClaudeOpus4_8` is the Claude Go SDK constant for Claude Opus 4.8, and it can name the fallback model in a server-side refusal fallback (a beta feature). When Claude Fable 5.2 (`claude-fable-5-2`) issues a policy decline, the fallback model re-serves the request within that same `client.Beta.Messages.New` call.

```go
Fallbacks: anthropic.BetaFallbacksParamUnion{
    OfBetaFallbackArray: []anthropic.BetaFallbackParam{{Model: anthropic.ModelClaudeOpus4_8}},
},
```

The request also needs the `anthropic.AnthropicBetaServerSideFallback2026_07_01` beta. Only the Claude API and Claude Models on Google Cloud (Anthropic managed) are documented as supporting this behavior.